**Two IAM actions that cover Bedrock inference**

Allowing `bedrock:InvokeModel` and `bedrock:InvokeModelWithResponseStream` is the minimum for Amazon Bedrock inference from Claude Desktop on 3P when users authenticate by named profile or in-app AWS sign-in. One `Allow` statement lists both, with `Resource` set to `*`:

```json
{"Version": "2012-10-17", "Statement": [{"Effect": "Allow", "Action": ["bedrock:InvokeModel", "bedrock:InvokeModelWithResponseStream"], "Resource": "*"}]}
```

The administrator enters this JSON in the IAM Identity Center console as the inline policy of the permission set.